Multi Round-Trip is the group of types in the Model Context Protocol (MCP) 2026-07-28 schema for requests that a server cannot finish without more input. It contains three types. `InputRequiredResult` is what the server sends to say that additional input is needed before the request can be completed. `InputRequests` is the map of server-initiated requests that the client must fulfill. `InputResponses` is the map of the client's answers to those requests.